One line breaks the pattern in an event-ticketing team's nightly reconciliation job. The agent and the environment are linked by relative file path, and the developer is about to link the credential container the same way.

In a Claude Managed Agents deployment file synced by `ant apply` (Anthropic's `ant` CLI, 2.18.0 or later), `vault_ids` takes `vlt_...` IDs, not paths. The work therefore has an order. First he applies the vault, then copies its ID from `claude-lock.json`, where each `resources` key is the file's path as the plan prints it:

```sh
ant apply vaults/team.yaml
jq -r '.resources["./vaults/team.yaml"].id' claude-lock.json
```

The ID goes into the deployment's frontmatter:

```yaml
agent: ../agents/reconciler.md
environment_id: ../environments/cloud.yaml
vault_ids: [vlt_...]
```

With that saved, `ant apply deployments/nightly.md` syncs the deployment.